**Q: The example Glean search call for the enterprise-search skill sets `facetBucketSize`, even though it doesn't do anything with facets. Why is it there, and can I drop it?**

Keep it. `requestOptions.facetBucketSize` is an integer giving the maximum number of facet buckets to return, and real Glean requires it on `/rest/api/v1/search` requests. For that reason the enterprise-search skill's API reference in anthropics/claude-tag-plugins says to always include it. On Glean-compatible backends that ignore facets, sending the field is harmless, so the same request body suits both kinds of server. The reference's example uses a value of 10:

```json
{
  "query": "vacation policy",
  "pageSize": 5,
  "requestOptions": {
    "facetBucketSize": 10,
    "datasourcesFilter": ["confluence", "gdrive"]
  }
}
```